**Q: I work in HR and was curious how much people like me use Claude Cowork, but I can't find an HR line in Anthropic's numbers. Am I missing it?**

You aren't missing it, because there is no such line. The taxonomy behind Anthropic's May 2026 Claude Cowork usage study had no standalone category for HR, and none for marketing or finance either. According to Anthropic, those three functions are best represented by the category "business process and operations," which covers tasks like building onboarding checklists and reconciling spreadsheets. Anthropic said this is likely part of the reason that category occupied a third of all usage (33.4% of sampled sessions). The company listed this as a limit on what its taxonomy could split out.